Break reminders and quiet hours are Claude settings that you configure in **Settings > Wellbeing**, or **Settings > Time and focus** in the older Settings layout. Your choices for them aren't part of a Claude data export. The export does include saved monthly recaps, the usage summaries available on Free, Pro, Max, and Ultra plans, which the updated layout on the web and Claude Desktop also places under **Settings > Wellbeing**.